`DocumentBlockParam::from_file_id()` creates a document block that points to a file you uploaded earlier. In the Anthropic Rust SDK (in beta), a message refers to an uploaded file by its ID, so the function takes a reference to that ID. The value comes from the `id` field of what `client.files().upload()` returns, which means the upload to the Claude API happens first.

```rust
let upload = Upload::from_path("report.pdf")
    .await?
    .content_type("application/pdf");
let file = client.files().upload(upload).await?;
let document = DocumentBlockParam::from_file_id(&file.id);
```